Translators need to hear about idioms to avoid, character expansion and cultural context, and a Localization Notes section at the end of a four-part template covers that. Ahead of it come Recommended Copy, then Alternatives, then Rationale. Alternatives lays out options A, B and C in a table showing each one's copy, tone and "Best For" use, while Rationale argues for the wording from user context, clarity and action-orientation. This is the output format of the ux-copy skill in Anthropic's Design plugin.